A baseline element list is only a starting point for a civil chart in Anthropic's litigation-legal plugin, so Claude is told to check with the user which pattern instruction or statute controls before it maps anything. The baseline itself comes from `references/element-templates.md` in the skill's own directory. The user also has to name the side and the cause of action or defense being charted. These requirements belong to the `--civil` mode of the `/claim-chart` skill.